To estimate how much a coming season will change demand, last year's units sold in the same calendar window can be divided by last year's units sold in the trailing 28 days:

```
seasonal_factor = units_sold(same window, last year) ÷ units_sold(trailing 28d, last year)
```

The result, worked out per item or per category, scales the 28-day rate known as the sizing velocity, and it also scales the stockout velocity for projections into the season. Anthropic's inventory-planner skill, in the Small Business plugin, gives Claude this method for cases with a year or more of history, meaning at least 400 days.